Planning and execution call for different amounts of reasoning in Claude Code. Writing the plan is the highest-value use of Opus, because deeper reasoning pays off at that stage. Executing a sound plan is largely mechanical work that Sonnet can do for a fraction of the price. Claude Code packages this pattern, Opus for the planning and Sonnet for the execution, as a single command: `/model opusplan`. Which versions of these models an account has changes over time, and `/model` is the authority on that.